**400 vs 529 when redeeming a Claude fallback credit token: same handling?**

No. With fallback credit (beta, header `fallback-credit-2026-07-01`), a refused request is retried on another model with the refusal's token, and the two errors mean different things. A 400 error says the API rejected this retry, so your code moves to the next, simpler one: from continuing the partial response, to resending the original request with the token, to resending with no token (skipped when server tools have run). A 529 error saying that redemption is temporarily unavailable keeps the token, and the SDK retries it. Stepping down there could give up a credit that is still usable. In the Python SDK, the step-down loop therefore catches one exception only:

```python
except anthropic.BadRequestError:
    if index == len(attempts):
        raise
```